A logistics startup wants a Claude agent to run shell scripts against shipment manifests on its own servers, and the backend team writes only TypeScript. Managed Agents (beta) supports this through a self-hosted environment: Anthropic runs the agent loop while tools execute on the startup's machine. The process doing that work is `EnvironmentWorker`, which polls the work queue, dispatches items and executes tools. In the TypeScript SDK, the client authenticates with the environment key passed as `authToken`, and both key and environment ID are read from environment variables.

```typescript
import Anthropic from "@anthropic-ai/sdk";
import { EnvironmentWorker } from "@anthropic-ai/sdk/helpers/beta/environments";

const environmentKey = process.env.ANTHROPIC_ENVIRONMENT_KEY!;
const environmentId = process.env.ANTHROPIC_ENVIRONMENT_ID!;
const client = new Anthropic({ authToken: environmentKey });
const ctrl = new AbortController();

await new EnvironmentWorker({
  client,
  environmentId,
  environmentKey,
  workdir: "/workspace",
  signal: ctrl.signal
}).run();
```

`.run()` is the always-on mode and keeps looping until it is cancelled.